Signing in with Claude has no support in Microsoft Foundry, so the app for it is created in an organization on the first-party Claude API. Two other unsupported features have replacements as well. User profiles, served by the `/v1/user_profiles` endpoints, are created on the Claude API. Server-side fallback, set with the `fallbacks` parameter, gives way to the client-side fallback pattern. These gaps apply to Claude in Microsoft Foundry whether a deployment is hosted on Azure or on Anthropic.